**What each check in an Entra federation rule protects against (Claude API)**

A federation rule is the Anthropic-side record that decides which Microsoft Entra tokens may be exchanged for Claude API access tokens under Workload Identity Federation. The recommended `match` block combines three conditions, and each closes a different gap. For v2.0 tokens it looks like this:

```json
{
  "audience": "<APP_ID>",
  "claims": {
    "oid": "<OBJECT_ID>",
    "tid": "<TENANT_ID>"
  }
}
```

| Risk | Control |
|---|---|
| Another identity in the same tenant obtains a valid token | `claims.oid` set to the managed identity's full object ID |
| The issuer record is edited later | `claims.tid` set to the tenant ID |
| A token meant for a different application is presented | `audience` set to the exact `aud` from a decoded token |
| One workload must lose access | A separate rule per managed identity |

The first row has the widest reach. A tenant's Claude API audience is shared, and every identity in the tenant can ask Entra for a token addressed to it. Such tokens all carry the expected `aud` and `tid`, so those two conditions cannot tell workloads apart. A rule lacking an `oid` match, or an `azp`/`appid` match in its place, authorizes every managed identity and service principal in the tenant.

The second row overlaps with the issuer URL, which already confines tokens to one tenant. Pinning `tid` keeps the tenant restriction in the rule itself if the issuer's configuration drifts.

The last row concerns how rules are organized rather than their contents. When each identity has its own rule, one workload's access can be revoked while the rest continue to authenticate.